**Reducing lost updates between sessions**

For Claude Code sessions on one machine that send each other frequent updates, ask Claude to send fewer, bigger messages, for example one report at the end of a session's task. Anything already discarded by the receiving inbox should be assumed unread. Claude is told this as well, along with an instruction to hold off on resending and fold the still-relevant content into one message later. This is the handling for the report `Cross-session message was dropped at the recipient session's inbox`.